**Q: What actually changes in Claude Code once a plugin is installed? And is this a terminal-only thing?**

A Claude Code plugin is a bundle of extensions, and installing one adds its skills, agents, hooks, and MCP servers to Claude Code on your machine. You get plugins from a marketplace, which is a catalog that lists them, such as Anthropic's official `claude-plugins-official`.

Plugins are not limited to the terminal. You can install them for use in the terminal, the desktop app, an IDE such as VS Code, or a cloud session. The steps differ from one surface to the next: the terminal uses `/plugin install`, for example, while a cloud session uses plugins added to your claude.ai account.